**Q: My dev container is rebuilt and Claude Code is installed. How do I log in? I use an Anthropic Console account, but a colleague goes through Amazon Bedrock. Same steps for both of us?**

You both start the same way: open a terminal in the rebuilt container, run `claude`, and follow the authentication prompt. What appears at that prompt depends on the provider.

With Anthropic as your provider, you sign in through a browser using a Claude account or an Anthropic Console account. With Amazon Bedrock, Google Cloud's Agent Platform or Microsoft Foundry, Claude Code uses your cloud provider credentials. Your colleague should pass those into the container as environment variables through `containerEnv`, a Codespaces secret or the cloud's workload identity, and should not mount credential files from the host.